A freelance programmer making an in-chat seating chart for a wedding planner wants the client library pasted directly into one HTML file, but wonders how his own script will reach the library's classes once both share a block.

For MCP-app widgets (interactive UI rendered inline in chat), the `build-mcp-app` skill in Anthropic's `mcp-server-dev` plugin uses the `app-with-deps` export of `@modelcontextprotocol/ext-apps`. This is a self-contained browser build of about 300KB, minified ESM that ends in `export{…}`. To use it from an inline `<script type="module">` block, the export statement is rewritten at build time into a global assignment, with each exported name mapped to its local name. The skill applies this replacement to the bundle's text:

```ts
.replace(/export\{([^}]+)\};?\s*$/, (_, body) =>
  "globalThis.ExtApps={" +
  body.split(",").map((pair) => {
    const [local, exported] = pair.split(" as ").map((s) => s.trim());
    return `${exported ?? local}:${local}`;
  }).join(",") + "};",
);
```

His widget then reads what it needs from `globalThis.ExtApps`.